Comprehensive end-to-end debugging in Claude Code can draw on two sources together: a user's backend observability tools and data from LogRocket. The claim that the two can be combined is made in the Claude plugin marketplace listing for the LogRocket plugin, which lets Claude Code query session replays, metrics, issues and user behavior in natural language.